**Halfway through a long run, my agent turned out to need a second service's credentials from a different vault. How do I swap it in?**

You can't change a session's vaults after it exists. In Claude Managed Agents (beta), vaults (the workspace-scoped stores for credentials) are attached through `vault_ids`, and that field is accepted at session create time only. For session update, the SDK docstring describes the field as "Not yet supported; requests setting this field are rejected", so sending it produces a rejected request rather than a new attachment. To use the other vault, create a new session whose `vault_ids` includes it. For future runs, work out which services the task may call before creating the session and pass every needed vault then.